**Check-in backoff and goal restoration in Claude Code**

Thirty minutes, then one hour, then every two hours: that became the spacing of repeat check-ins on long-running background work in Claude Code 2.1.239, released August 21, 2026. The previous schedule had repeated at a fixed 30-minute interval. In the same release, a session reopened through the `claude --resume` picker started coming back with its active goal restored. Both changes belonged to the `/goal` command.